Arbitrage data from Kpler is available to Claude through six read-only tools whose names all begin with `kpler_get_arbitrage_`. Two are named for time series: `kpler_get_arbitrage_timeseries` and `kpler_get_arbitrage_timeseries_rolling`. The other four are `kpler_get_arbitrage_regions`, `kpler_get_arbitrage_products`, `kpler_get_arbitrage_combinations` and `kpler_get_arbitrage_benchmarks`. All six belong to the Kpler MCP connector, a plugin listed in the Claude marketplace.